The to-do list of a developer at a hotel housekeeping app has an item at the top: "Build a setup prompt that teaches Claude the file format." She assumes that this must come before Claude can help package her room-inspection report rules as reusable instructions.

That item can be crossed off. The packaging she wants is an Agent Skill on Claude Platform, and Claude models handle the Skill format and structure natively. Getting Claude's help takes neither a special system prompt nor a separate "writing skills" skill. An ordinary request is enough:

```text
Create a Skill that captures the room-inspection report rules we just used.
```

Claude responds with properly structured `SKILL.md` content, including appropriate frontmatter and body content. She should still read the draft afterward and ask Claude to remove any unnecessary explanations that it added.